**Where the Scopes Come From: Server-to-Server OAuth Versus User OAuth**

A backend that checks Zoom permissions must first learn which scopes a token carries. The Authorization Patterns reference in the Zoom plugin for Claude states that scopes are returned during the OAuth token exchange, not from API calls, and its example `getTokenInfo` function treats two token types differently.

| | Server-to-Server OAuth | User OAuth |
|---|---|---|
| Token as handled in the example | A JWT, three parts separated by `.` | An opaque access token |
| How scopes are obtained | Decoded from the token | Stored by the app at token exchange |
| What `getTokenInfo` does | Returns `scope`, `exp` and `aud` | Throws an error |

For Server-to-Server OAuth, the function splits the token on `.`. If three parts result, the second is base64-decoded and parsed as JSON:

```javascript
const parts = accessToken.split('.');
if (parts.length === 3) {
  const payload = JSON.parse(Buffer.from(parts[1], 'base64').toString());
  return {
    scope: payload.scope || '',
    exp: payload.exp,
    aud: payload.aud
  };
}
```

For User OAuth, the reference says scopes cannot be retrieved from the opaque token, so the application has to keep the `scope` value in its database next to the token when it arrives. The example OAuth callback does this after the exchange. It reads four fields from the response and saves the two tokens, the scope for later permission checks, and an expiry time:

```javascript
const { access_token, refresh_token, scope, expires_in } = response.data;

await saveTokenToDatabase({
  accessToken: access_token,
  refreshToken: refresh_token,
  scope: scope,
  expiresAt: Date.now() + (expires_in * 1000)
});
```